**The `ROLES` object in the Zoom plugin's authorization-patterns reference**

`ROLES` is a JavaScript object in the role-based access control example of the Zoom plugin's authorization-patterns reference. It defines four example roles for a developer's own backend; they are not Zoom's internal authorization mechanisms. Each role has a `scopes` list and a `description`: `admin` is "Full administrative access", `manager` is "Manage meetings and view users", `user` is "Manage own meetings and recordings", and `viewer` is "View-only access". The `viewer` entry shows the shape:

```javascript
  viewer: {
    scopes: [
      'meeting:read',
      'recording:read'
    ],
    description: 'View-only access'
  }
```